**What to import from `@anthropic-ai/sdk/helpers/beta/toolsets`**

`@anthropic-ai/sdk/helpers/beta/toolsets` is the module in Anthropic's TypeScript SDK that exports `BetaAbstractComputerToolset20260801`, the beta class you subclass to write a desktop driver for Claude's computer use tool. A driver is the code that actually operates the desktop. The same module exports four types that a driver uses: `BetaComputerToolsetOptions` for the constructor, `BetaToolsetCallContext` for each tool call, and the result types `BetaScreenshotResult` and `BetaComputerCursorPositionResult`.

```typescript
import {
  BetaAbstractComputerToolset20260801,
  type BetaComputerCursorPositionResult,
  type BetaComputerToolsetOptions,
  type BetaScreenshotResult,
  type BetaToolsetCallContext
} from "@anthropic-ai/sdk/helpers/beta/toolsets";
```

Your subclass's constructor hands its `BetaComputerToolsetOptions` object to `super(options)`.